A bike-share operator follows requests end to end in its tracing dashboard. Its maintenance agents reach their model through a strict gateway that drops any call bearing a header it doesn't recognize. The developer allowed `traceparent` long ago and expects tracing to need nothing more after upgrading.

Release 0.20.0 of self-hosted Claude Managed Agents differs from 0.18.0 here. When trace export is on, the server passes along a caller's `tracestate` header together with `traceparent`. A component that rejects unknown headers will see a header that isn't on its list.

The operator should add `tracestate` to the allowed headers on that model gateway, and on any MCP server that is equally strict. This applies only to deployments that export traces, and the change is made while the old release is still running.